You drop a host that you no longer trust from an agent's allowlist, and work that began an hour earlier may still be able to reach it. In Claude Managed Agents (beta), stricter limits are not assured for anything already underway, which can keep the previous limits to the end. Replace those sessions: stop them and create new ones. This step belongs after any tightening of an environment, including edits to `allowed_hosts`.